**Signed in through `/mcp`, but the server still won't connect**

After you finish authenticating a Model Context Protocol (MCP) server in Claude Code's `/mcp`, the connection can fail anyway. If there is no status or error code, the message holds only the error text. If there is an HTTP status or transport error code, the message adds it with a shortened address: scheme, host, and any named port, never path or query. Local, project, user, and managed configurations show the host as written, leaving `${VAR}` unexpanded. That shortened address, for example `https://mcp.example.com`, is called the origin.